Spreadsheets from the `/claim-chart` skill, in the litigation-legal plugin of Anthropic's claude-for-legal repository, carry one row per element of a claim, or one row per element × target when several targets are compared. Every evidence column is paired with a hidden source column holding the verbatim quote and the pin cite, meaning the precise location in the cited document. Cell comments in Excel, or notes in Sheets, show the quote on hover. Each evidence column also gets a `Verified` column, blank by default, which the reviewer marks.